**Q: Where's the job-submission wrapper for Binder Gauntlet on a cluster? Can't find one in the repo.**

There isn't one, and its absence is deliberate. Route B of Binder Gauntlet, the option in Anthropic's anthropics/life-sciences repository that runs each GPU step of the binder design loop as a cluster batch job, ships no wrapper script. The cluster README's reasoning is that your platform team already has conventions for GPU jobs. A Claude Code session that calls `kubectl` and `sbatch` directly, following the rules the README sets out, adapts to those conventions faster than a tool from the plugin's authors would. What the README offers instead is a cluster-side checklist, one example manifest per object and those rules.